Noor built an agent that is supposed to pick up each night where the previous run stopped. Its reports look reasonable, but she has no way to tell whether it truly remembered yesterday's findings or quietly started over.

An agent on the Claude Agent SDK that resumes its previous session remembers what it already found, and each run can be made to prove it. Noor has every run echo the previous run's findings back in its reply. A broken resume then shows up in the log the moment it happens.

The Claude Cookbook's scheduled repository reviewer does this in Python. It resumes with `ClaudeAgentOptions(resume=...)` and checks fields in replies validated against an `output_format` schema. Each resumed run prints a `RESUME-LINK` line with `same_session` and `recalled_findings`. When the session is lost, the echo is lost or recall hits zero, `RESUME-LINK-BROKEN` appears, and Noor alerts on it.